Multi-agent coordination in Claude Managed Agents lets a coordinator agent delegate work to specialist agents. Each specialist runs in its own context window, and all of them use the same shared file system. The specialists report back, and the coordinator synthesizes their findings into a single result. In an incident response example, three specialists contribute to one incident summary.